**Reviewing Claude Mythos 5 before adoption: safety, cost and lifecycle**

Claude Mythos 5 (`claude-mythos-5`) is the same model as Claude Fable 5, offered only to organizations verified through Anthropic's verification programs. A team evaluating it usually has three questions, and each has its own reference.

The first question is about safety: how was the model evaluated, and what was decided about deploying it? Anthropic answers in a system card, a document of safety evaluations and deployment decisions. One card covers Claude Fable 5 and Claude Mythos 5 together, so a reviewer interested in Mythos 5 reads the joint document, published at https://www.anthropic.com/claude-fable-5-mythos-5-system-card.

Cost comes second. Claude Mythos 5 charges $10 per million input tokens and $50 per million output tokens, but a realistic estimate also depends on batching and caching. The Claude Platform Pricing page, at https://platform.claude.com/docs/en/about-claude/pricing, carries the full price list with batch discounts and prompt caching rates. Look up the cache read rate for the specific model, since that price differs from one model to another.

The third question is how long the model will stay available. Claude Mythos 5 was released on June 9, 2026, and will retire no sooner than June 9, 2027. Every Claude model's lifecycle status and retirement commitment appears on the Model deprecations page, at https://platform.claude.com/docs/en/about-claude/model-deprecations, which makes it the place to compare Mythos 5's timeline with that of an alternative such as Claude Mythos 5.2, the current Mythos model.